A team may bump the minor or patch number of its Anthropic TypeScript SDK dependency several times and find its Claude API requests still on the same API version. The reason is that the API version follows the SDK's major version, fixed at whichever one was current when that major version came out. Reaching `2026-10-21` from an earlier release means moving `@anthropic-ai/sdk` up to 1.0.0, the first version that uses it. More generally, a major-version upgrade is the route to any newer API version.